A platform developer's release-notes agent on Claude Managed Agents asks her Python code to look up package versions in an internal registry. Those lookups are missing from her team's tool dashboard.

The Claude SDK didn't run this custom tool, so its OpenTelemetry span (a timed step in a trace) is hers to create and name. Copying the SDK's attribute convention lines it up with tool-runner spans in dashboards. In this code, `tracer` is her OpenTelemetry tracer, `call` is the `agent.custom_tool_use` event, `session` is the current session and `get_latest_version` is her function:

```python
with tracer.start_as_current_span(
    f"run_tool {call.name}",
    attributes={
        "gen_ai.operation.name": "execute_tool",
        "gen_ai.tool.name": call.name,
        "gen_ai.tool.call.id": call.id,
        "anthropic.session.id": session.id,
    },
):
    output = get_latest_version(**call.input)
```

The alternative is the `client.beta.sessions.events.tool_runner()` helper, which runs tools for her and emits `anthropic.custom_tool_use <name>` spans with these same attributes. Tracing is in beta, so names can change between versions.